**Which Claude models can do background compaction?**

*I figured summarizing in the background was limited to the newest Opus. We run Sonnet and Haiku too. Are they covered?*

It isn't limited to Opus. Background compaction, the beta feature that summarizes a conversation while it continues, supports these model IDs on the Claude API:

- Fable: `claude-fable-5-2`, `claude-fable-5-1`, `claude-fable-5`
- Mythos: `claude-mythos-5-2`, `claude-mythos-5-1`, `claude-mythos-5`, `claude-mythos-preview`
- Opus: `claude-opus-5-6`, `claude-opus-5-5`, `claude-opus-5`, `claude-opus-4-8`, `claude-opus-4-7`, `claude-opus-4-6`
- Sonnet: `claude-sonnet-5-6`, `claude-sonnet-5-5`, `claude-sonnet-5`, `claude-sonnet-4-6`
- Haiku: `claude-haiku-5-5`

The list varies on cloud platforms. For example, Claude Sonnet 4.6 is offered on Amazon Bedrock's `bedrock-runtime` but not on the other Amazon Bedrock surface.